**The ungrouped request as the reference total**

An ungrouped request, meaning the same request with its group-by values removed, supplies the total for a Usage and Cost Analytics API report by project or project tag. These reports are in beta (header `analytics-usage-cost-2026-08-24`). Compare the sum of the grouped rows against that figure. When the two differ only in the last few decimal places, rounding is the cause. When they differ by more, begin by confirming that the sum includes the rows that have no project or no tag value.